**I started Claude Code with `--restricted` and now it won't spin up a cloud session. Is the server blocking me?**

The server never sees the request. Claude Code refuses on the client, before any contact with the server, so no cloud session gets created. You see this line:

```text
Cloud sessions cannot be created from a --restricted session: they would not enforce it.
```

The reason is where the new session would run. A cloud session would live outside the restricted process you launched, and it wouldn't enforce restricted mode. Claude Code therefore declines to create one from any session started with `--restricted`. This is intended behavior, and a network or account problem isn't the cause. The `--restricted` flag exists in Claude Code v2.1.248 and later.